**Q: Okay, I ran `npm publish --access public` and it seemed fine, but I'm a little paranoid. Before I move on to the MCP Registry part, how can I double-check that the package actually made it?**

Visit the package's page on npm. For a package named `@my-username/mcp-weather-server`, the address is https://www.npmjs.com/package/@my-username/mcp-weather-server; swap in your own package name.

Checking at this point makes sense because the MCP Registry, which is currently in preview, hosts only metadata about Model Context Protocol servers. A package-based server's package must be published before the server is published to the registry. Once you see the package on npm, go on to install the `mcp-publisher` CLI.